**Finding finished examples of the Claude Code plugin layout**

After building a first Claude Code plugin with a single skill, a developer often wants to see how a complete plugin is arranged. A plugin is a directory of skills, agents, hooks, and MCP servers plus a `plugin.json` manifest, and Anthropic makes its own plugins available on GitHub as full examples of that structure. They can be browsed at https://github.com/anthropics/claude-plugins-official/tree/main/plugins, which is the `plugins` directory of the repository named `anthropics/claude-plugins-official`.